Support volume at an e-reader company peaks overnight, when nobody is around to approve anything. The developer asks whether the ticket agent's drafting and help-page lookups really need a human sign-off.

For this agent on Claude Managed Agents (beta), they do not. It holds three built-in tools, `read`, `write` and `web_fetch`, and the last two are set like this in the toolset's `configs` (Python):

```python
{"name": "write", "enabled": True, "permission_policy": {"type": "auto"}},
{
    "name": "web_fetch",
    "enabled": True,
    "allowed_domains": ["help.example.com"],
    "permission_policy": {"type": "auto"},
},
```

Suppose a customer's ticket steers the agent into using these tools. With them it can change files in the sandbox or open help center pages, and no more. That limited reach is why `always_ask` is unnecessary here. Under `auto`, the server allows, denies or pauses each call. It is not a human checkpoint, so a tool whose calls a person must review still needs `always_ask`.